A graduate student is reviewing journal articles set in two columns, with subsections tucked inside larger sections. When he copies the text out, lines from the left and right columns run together and the hierarchy of headings disappears.

The LlamaParse plugin, which connects Claude to the LlamaParse document service, targets this case. Its Claude marketplace listing names complex page layouts as one kind of document where LlamaParse is especially helpful, and gives multiple columns and nested sections as examples. The listing's reasoning is that such pages "need dedicated layout parsing, not just text extraction." Text extraction pulls out the words, while layout parsing also deals with how they are arranged on the page.

To use it on his articles, the student needs a LlamaParse account and the plugin added to Claude.